Server-side `fallbacks`, a beta on the first-party Claude API, needs a beta value that matches the form of the setting. The string form shown here requires `server-side-fallback-2026-07-01`:

```json
{ "fallbacks": "default" }
```

The array form is more flexible about the beta, since it works with `server-side-fallback-2026-07-01` or with the earlier-dated `server-side-fallback-2026-06-01`. The June-dated value therefore covers the array form only.